**`run_test_case(test_case)`**

`run_test_case` is the Python function that integrates a model grader (an AI model that scores outputs) into the prompt evaluation built in Claude Academy's course on Claude with Google Cloud's Vertex AI. It gets an output from `run_prompt`, passes the test case and that output to the grader function `grade_by_model`, and extracts the grade's score and reasoning. The returned dictionary has four keys: "output", "test_case", "score" and "reasoning".

```python
def run_test_case(test_case):
    output = run_prompt(test_case)
    
    # Call the model grader
    model_grade = grade_by_model(test_case, output)
    score = model_grade["score"]
    reasoning = model_grade["reasoning"]
    
    return {
        "output": output, 
        "test_case": test_case, 
        "score": score,
        "reasoning": reasoning
    }
```